**I'm building a timeline view for self-hosted work items and already use `acknowledged_at`. What other timestamps does the Claude API give me, and is there any user-supplied data on the item?**

A `BetaSelfHostedWork` object, the beta Claude API's unit of work in a self-hosted environment, has five more RFC 3339 timestamps:

- `created_at`: when the work was created
- `started_at`: when execution started
- `latest_heartbeat_at`: the most recent heartbeat
- `stop_requested_at`: when a stop was requested
- `stopped_at`: when execution stopped

Only `created_at` is always a string. The other four can be null, so your timeline has to allow for missing values. User-supplied data is in `metadata`, a map of user-provided string key-value pairs associated with the work item, such as `{"foo": "string"}`.